A long chat that had been reading from the prompt cache suddenly gets re-processed from the start right after the application updated its instructions. In the Claude API this follows from changing the top-level `system` prompt, which sits in front of all earlier turns and so breaks the prefix they were cached under. Position is what matters: an instruction added behind the history changes nothing that was cached. The mechanism for that is the mid-conversation `role: "system"` message in `messages[]`, usable where the model and platform support it (not on Claude Sonnet 5).